**A shell command that didn't run and showed no approval prompt**

A user working in the Claude tab of Claude Desktop may find that one of Claude's shell commands never ran and that no approval request appeared. If the session is in **Manual** mode, the version is 19.28495.1 or later, and the deployment uses an LLM gateway, this matches what happens when the model provider behind the gateway reviews the command and flags it. The provider's review stops flagged commands without asking anyone for approval.